`flush=True` is the argument to Python's `print()` that makes streamed Claude output show immediately. Always pass it when printing tokens from a Claude API stream, as in `print(text, end="", flush=True)`. With the Claude API Python SDK, the call sits in the loop over `stream.text_stream`, which yields the text of the response chunk by chunk.

```python
with client.messages.stream(
    model="claude-opus-5-6",
    max_tokens=64000,
    messages=[{"role": "user", "content": "Write a story"}]
) as stream:
    for text in stream.text_stream:
        print(text, end="", flush=True)
```